Telling one bidder what a rival offered leaks information just as disclosing the current supplier's price does, and that price would hand every bidder the number to land just under. A buyer who requests such a disclosure therefore gets a follow-up draft with the competing bid left out, plus an explanation. Bids quoted in two different currencies stay unconverted and get no ranking relative to one another. Both rules come from `supplier-quote-request`, the sourcing skill in the Claude for Manufacturing plugin.